**stdio MCP server configuration in Claude Code plugins**

A stdio server is a Model Context Protocol (MCP) server that a Claude Code plugin runs locally as a child process. Its entry names a `command` and a list of `args`. The stdio examples in the plugin-dev mcp-integration reference contain no `type` field:

```json
{
  "my-server": {
    "command": "node",
    "args": ["${CLAUDE_PLUGIN_ROOT}/servers/my-server.js"]
  }
}
```

An optional `env` object hands environment variables to the process, for example `"API_KEY": "${MY_API_KEY}"` or `"LOG_LEVEL": "debug"`.